Two partners who run a bicycle repair-quote assistant on the Claude API disagree about where the money goes. One blames long answers; the other suspects the prompt cache rarely hits. Both opinions come from reading the code.

Their application already writes `response.usage` to its logs for every request, and that record can settle the argument. A representative day's worth of these entries shows the cache hit rate (through `cache_read_input_tokens` and `cache_creation_input_tokens`), how tokens split between input and output, and how much is spent on thinking. Pulling the entries costs nothing in API spend, because the requests have already been made.

Checking for such logs belongs before any ranking of cost levers on estimates. The data also determines how savings are reported: with app-side usage logs, each lever's ceiling is quoted as a percentage of the current bill, whereas a pure code read supports only relative buckets.